Server-side fallback must be requested on each call. It is in beta on the Claude API and on Claude Models on Google Cloud (Anthropic managed), and a request to `beta/messages/create` opts in by including the `fallbacks` field. The header `server-side-fallback-2026-07-01` makes the field available, but a request that sends only the header never falls back. The sole trigger is a refusal from a safety classifier. The setting lasts for that one request, and model calls made by your own tools don't inherit it.